# Local debugging of the Claude Office add-in: macOS and Windows compared

Anthropic's claude-for-msft-365-install plugin lets an admin sideload the Claude Office add-in's manifest, that is, install a local copy on one machine for testing. The goal is the same on macOS and Windows, but the mechanics differ.

| | macOS | Windows |
|---|---|---|
| Install command | `./scripts/sideload-addin.sh ~/path/to/manifest.xml` | `.\scripts\sideload-addin.ps1 C:\path\to\manifest.xml` |
| What is written | A `<Id>.manifest.xml` file | A registry value named by the `<Id>` |
| Where it goes | Each Office app's `Documents/wef` folder | `HKCU:\SOFTWARE\Microsoft\Office\16.0\Wef\Developer` |
| Step before reopening the app | `pkill -f "Microsoft Excel"` | Check Task Manager |
| Where the add-in appears | Insert → My Add-ins | Insert → My Add-ins, and also the Home tab / Shared Folder group |

Several things hold on both platforms. Each script takes the add-in's identifier, `<Id>`, from the manifest itself. Each performs direct file or registry writes, and neither goes through `office-addin-dev-settings`.

A full quit and reopen of Excel, Word or PowerPoint is also required on both. An app that is merely in the background still counts as running: on macOS it won't rescan the folder, and on Windows it won't re-read the registry.

The platforms diverge again when the admin needs the add-in's JS errors, network tab or debug logs. The add-in runs in an embedded WebView, which has no address bar and no built-in F12, so the host operating system's browser devtools have to be attached. Each OS has its own recipe for that, using Safari Web Inspector on macOS and Edge DevTools on Windows.